Diffing a cloud session's changes against a branch other than the base branch became possible in Claude Code on the web with release 2.1.274 (September 17, 2026). Until then the base branch was the only comparison available. Any branch can be chosen in the session's diff view through the picker labeled "Compare against".